# How to Set Up the Context Engineering Cookbook in Python

The Claude Cookbook "Context engineering: memory, compaction, and tool clearing" was published on March 20, 2026. Its notebook was run with `claude-sonnet-4-6` and version 0.84.0 of the anthropic Python SDK.

**1. Check Python.** The notebook needs Python 3.11+.

**2. Move to the right folder.** When running from the cookbooks repo, set the working directory to `tool_use/context_engineering`.

**3. Provide the API key.** Export `ANTHROPIC_API_KEY`, or create a `.env` file in that directory:

```
ANTHROPIC_API_KEY=your-key-here
```

**4. Install the packages** from a notebook cell:

```
%pip install anthropic python-dotenv matplotlib
```

**5. Confirm that `research_corpus.py` sits alongside the notebook.** It defines `CORPUS`, a dict of eight synthetic review documents on model organisms for aging research. To use your own documents, replace the dict.

With setup done, the notebook teaches three techniques:

- **Clearing tool results.** `clear_tool_uses` puts a cap on token growth within a session when large, re-fetchable results, like file reads and API responses, dominate the agent's context.
- **Server-side compaction.** Compaction summarizes a long conversation and yields a compaction block, which you serialize back so the conversation can continue. You also probe what survives the summary, and you can replace the default compaction prompt so that it preserves what your agent needs.
- **Cross-session memory.** You implement a file-backed memory handler that the model drives itself, allowing Session 2 to resume where Session 1 stopped. You can guide what the agent writes to `/memories`.